Newest first is the order in which the Claude Enterprise Plugins API returns a plugin's version history, so item one is the version that `latest_version_id` identifies. A key with `read:plugins` can fetch the history from `GET /v1/organizations/plugins/{plugin_id}/versions`, choosing a `limit` between 1 and 1,000. In the Anthropic Python SDK the matching method is `client.organization.plugins.versions.list`, and looping over its result pulls in later pages automatically.

```python
import anthropic

client = anthropic.Anthropic()

versions = client.organization.plugins.versions.list(
    "plugin_01Hq3vX8kZcN2mB7pR4tY9wL", limit=50
)
ids = [version.id for version in versions]
```